"Getting Started with Claude Design" compares Claude Design with a general chat tool as one of its three topics. The on-demand Anthropic webinar explains where Claude Design is the better choice and also where it isn't. Four kinds of work are named for the comparison: decks, one-pagers, social graphics and mockups. On the webinar's page, this topic is listed as "When to use Claude Design."